The fingerprint that cache diagnostics retains for a Claude Messages API request holds cryptographic hashes and token-count estimates and nothing else. Anthropic does not store the raw text of prompts or of Claude's outputs for this feature. Each fingerprint is keyed by the response `id`, scoped to the organization and workspace, kept for a short period so the next request can be compared, and used for no other purpose. Only requests that include the `diagnostics` object create one.